Every Friday, Priya, an account manager at a marketing agency, has to tell a client how far a campaign has come, what is still open and how much time the team has spent. Gathering the answers means opening several screens, and she only needs to look things up, not change anything.

The agency works in Zoho Projects, and the Zoho Projects MCP connector covers this kind of lookup. It is an entry in the Claude marketplace that gives AI assistants tools for working with Zoho Projects in natural language. Its listing names four reading abilities: it can retrieve project data, track progress, identify tasks and milestones, and access time-tracking information.

For Priya's update, progress tracking speaks to how far the campaign has come, task and milestone identification shows the work involved, and time-tracking information addresses the hours spent.